**Questions and answers on programmatic tool calling availability**

*What is the feature, and which endpoint carries it?*
Programmatic tool calling lets Claude call your tools from code running in a code execution container. You use it via the Messages API, and its data handling terms apply to `/v1/messages` requests made with the `code_execution` tool.

*Can I use it in Managed Agents?*
No. Managed Agents doesn't provide programmatic tool calling.

*Does it qualify for zero data retention?*
It doesn't. The feature relies on code execution containers, and their data is retained for as long as 30 days.

*Is it HIPAA eligible?*
No, it isn't eligible for HIPAA either.

*Which models support it on Claude Models on Google Cloud (Anthropic managed) and Microsoft Foundry (hosted on Anthropic)?*
Both platforms list the same set. From the Opus family there are Claude Opus 5.6, Opus 5.5, Opus 5, Opus 4.8, Opus 4.7, Opus 4.6 and Opus 4.5. The Sonnet entries are Claude Sonnet 5.6, Sonnet 5.5, Sonnet 5 and Sonnet 4.6. Claude Fable 5.2, Fable 5.1 and Fable 5 are included, as are Claude Mythos 5.2, Mythos 5.1 and Mythos 5, along with Claude Haiku 5.5.

*How does the Claude API's list compare?*
It contains every one of those models plus one more. On the Claude API, the Messages API supports Claude Fable 5.2, Fable 5.1 and Fable 5; Claude Mythos 5.2, Mythos 5.1 and Mythos 5; Claude Opus 5.6, Opus 5.5, Opus 5, Opus 4.8, Opus 4.7, Opus 4.6 and Opus 4.5; Claude Sonnet 5.6, Sonnet 5.5, Sonnet 5 and Sonnet 4.6; Claude Haiku 5.5; and Claude Mythos Preview, which only the Claude API lists.